Type labels are one group of the issue triage labels required in Model Context Protocol (MCP) SDK repositories, and one is picked per issue. The label `bug` means something isn't working, `enhancement` marks a request for a new feature, and `question` indicates that further information is requested. A repository that uses GitHub's native issue types satisfies the requirement without type labels.